An engineering lead at a small software firm wants a record of what changed each time the team updated the Zoom component in its Mac product. He opens the downloaded package expecting a detailed history and finds that it points elsewhere.

That matches a note in the Zoom plugin for Claude, the partner-built plugin in Anthropic's knowledge-work-plugins repository. Its versioning reference for the Zoom macOS Meeting SDK says that the changelog in the SDK package is external-link based. For that reason, it advises developers to maintain local upgrade notes for exact behavior changes.

In practice, the lead asks his team to keep its own notes alongside the project. Whenever they upgrade the macOS Meeting SDK, they write down exactly how behavior changed, so that the record does not depend on the links in the packaged changelog.